# Q&A: Mouse, Drag and Tab Actions in the Browser Toolset of the Claude Beta Messages API

**Q: I got an element reference like "ref_7" back from `find`. I can just pass that as the drop point for a drag in Claude's browser toolset, right?**

No. In the browser toolset of the Claude API's beta Messages endpoint, the `left_click_drag` action takes coordinates only. Its input type, `BetaBrowserLeftClickDragInput`, describes a press at `from`, a drag to `target`, and a release. Both fields must be coordinate targets (`BetaBrowserCoordinateTarget`), so an element reference is not valid for either the starting point or the end point. A drag input looks like this:

```json
{
  "from": { "type": "coordinate", "x": 120, "y": 300 },
  "target": { "type": "coordinate", "x": 480, "y": 300 }
}
```

**Q: New to browser automation with Claude here. When an action gives an x and y position, where is zero, and what units are those numbers in?**

In the Claude beta Messages API, a position is expressed as a `BetaBrowserCoordinateTarget`, which is a point in the browser viewport. The units are viewport pixels, and the frame is the same one used by a full-viewport screenshot. The object has three fields: `type`, which is always `"coordinate"`; `x`, the number of pixels from the viewport's left edge; and `y`, the number of pixels from its top edge. Each number has a minimum of 0, so the point (0, 0) sits at the viewport's top-left corner and negative values are out of range.

```json
{ "type": "coordinate", "x": 0, "y": 0 }
```

**Q: My understanding is that an ordinary left click in the browser toolset can aim at an element, not just at pixels. Correct?**

Yes, that is correct. The `left_click` action in the browser toolset of the Claude beta Messages API, whose input type is `BetaBrowserLeftClickInput`, left-clicks either at a viewport coordinate or on an element by reference. An element reference is a string such as "ref_7" returned by an earlier `read_page` or `find` result. Such references are scoped to the tab that produced them and become stale after navigation or a major re-render. This sets `left_click` apart from `left_click_drag`, whose start and end points must both be coordinates.

**Q: I've used plenty of automation frameworks, and I want to build my own drag gesture instead of relying on a one-shot drag. Is there a way to press the mouse button and keep it held?**

Use `left_mouse_down`. In the browser toolset of the Claude beta Messages API, this action (input type `BetaBrowserLeftMouseDownInput`) presses the left mouse button at a viewport coordinate and holds it. The position goes in `target`, which is a `BetaBrowserCoordinateTarget`: a point measured in viewport pixels from the left and top edges. To perform a custom drag, pair it with `left_mouse_up`, the action that lets the button go. An input for the press step:

```json
{
  "target": { "type": "coordinate", "x": 200, "y": 150 }
}
```

**Q: Browser toolset, button held down. How do I let go?**

With the `left_mouse_up` action. In the Claude beta Messages API's browser toolset, `left_mouse_up` releases the left mouse button at a viewport coordinate, and its input type is `BetaBrowserLeftMouseUpInput`. It is the counterpart of `left_mouse_down`, which presses and holds the left button at a viewport coordinate, and the two are paired to perform a custom drag. When a call to this action appears as a tool use block, the block is a `BetaBrowserLeftMouseUpToolUseBlock` with `name: "left_mouse_up"` and `toolset_name: "browser"`.

**Q: I assumed every drag or mouse press has to name a tab, otherwise it fails when several tabs are open. Is the tab ID required?**

It is optional. In the Claude beta Messages API, the inputs of the `left_click_drag` and `left_mouse_down` browser actions both accept `tab_id`, typed as an optional string or null, which names the tab to act on. When `tab_id` is omitted, the action defaults to the active tab. It comes into play when the drag or press should happen in a particular tab. Here is a `left_mouse_down` input with `tab_id` set, where the tab ID is a placeholder:

```json
{
  "target": { "type": "coordinate", "x": 64, "y": 90 },
  "tab_id": "<tab id>"
}
```

**Q: So the browser session has ended up with a bunch of tabs open and I've honestly lost track. Does the toolset have some way to see what's open?**

It does: the `list_tabs` action. In the browser toolset of the Claude beta Messages API, `list_tabs` (input type `BetaBrowserListTabsInput`) lists all open tabs and gives three things for each one: its tab_id, its title and its URL. The title and URL show what each tab contains, while the tab_id identifies it. Other browser actions take a tab identifier too. For example, `left_click_drag` and `left_mouse_down` accept an optional `tab_id` naming the tab to act on, and `close_tab` closes the tab with a given `tab_id`.

**Q: I'm writing a parser for browser mouse calls. Which fields should I expect on the tool use blocks?**

In the Claude beta Messages API, the tool use blocks for `left_click`, `left_click_drag`, `left_mouse_down` and `left_mouse_up` (for example, `BetaBrowserLeftClickToolUseBlock`) share one layout. Each has `type: "tool_use"`, an `id` string matching the pattern `^[a-zA-Z0-9_-]+$`, an `input` whose type is specific to the action, a `name` equal to the action's name, and `toolset_name: "browser"`. A `left_mouse_down` block, with an illustrative `id`:

```json
{
  "type": "tool_use",
  "id": "example_id-1",
  "name": "left_mouse_down",
  "toolset_name": "browser",
  "input": {
    "target": { "type": "coordinate", "x": 200, "y": 150 }
  }
}
```

**Q: I heard a browser tool call can record whether the model made it itself or something else did on its behalf. True?**

True. Browser tool use blocks in the Claude beta Messages API, such as `BetaBrowserLeftClickDragToolUseBlock` and `BetaBrowserLeftMouseDownToolUseBlock`, have a `caller` field of type `BetaToolUseCaller`. It states which party invoked the tool call: either the model directly, or a server tool acting on the model's behalf. The field is optional, so code that reads these blocks should not assume `caller` is present. It sits alongside the block's other fields: `type`, `id`, `input`, `name` and `toolset_name`.

**Q: Are there config types for individual browser actions, or only their input types?**

Individual actions have their own config types as well. The Claude beta Messages API defines per-action config override objects for the browser toolset, separate from the input types that describe a call. They include `BetaBrowserLeftClickDragConfig` for `left_click_drag`, `BetaBrowserLeftMouseDownConfig` for `left_mouse_down`, `BetaBrowserLeftMouseUpConfig` for `left_mouse_up`, and `BetaBrowserListTabsConfig` for `list_tabs`. Each holds the config overrides for the one action it is named after. For instance, `list_tabs` has `BetaBrowserListTabsConfig` for its overrides and `BetaBrowserListTabsInput` for its input.